**Briefing: time configuration in the Claude for Manufacturing plugin**

**Why it gets special care.** The plugin's `onboarding` skill describes its Step 4, the time interview, as "the highest-risk configuration in the plugin." The full procedure, including how to read each result, is in `reference/time-config.md`.

**What is captured.** The interview begins with the timezone of each data source and whether its timestamps are zone-aware or naive. It then covers the shift pattern, the production-day boundary, cross-midnight attribution and the definition of planned production time.

**The question that is always asked.** The production-day boundary is the point at which the plant's production day begins. Claude is told never to assume midnight and to raise the boundary as its own direct question in the plant's terms. The skill's sample wording is: *"Your 23:00 shift runs past midnight. Does its output belong to the day it started or the day it ended, and when does your production day begin?"* The question is put even when the answer looks obvious, since a wrong boundary shifts a whole shift of output to the wrong day on every report that follows.

**How the answers are tested.** After the interview comes the offset self-check, also called the clock-skew check. Claude takes one event that two systems both recorded, converts the two timestamps with the declarations just captured, and reports the skew it observes. Any non-zero skew means the declared configuration is wrong, and the skill calls catching that "the entire point of the step."

**Several plants.** Time is one of four site-scoped groups, together with vocabulary, capability and machining data. Step 6 confirms whether there is one plant or several. Site-scoped groups are asked per site, and Claude offers inheritance rather than repeating the interview, following the rule in `reference/config-profile.md`.